Whether a Claude API model string carries over unchanged to Google Cloud depends on the offering. For Claude Opus 4.5, now deprecated, `claude-opus-4-5-20251101` is also the ID on Claude Models on Google Cloud (Anthropic managed), so no edit is needed there. The other offering replaces the hyphen before the date with an at sign, giving `claude-opus-4-5@20251101`. That form belongs to Claude Models on Google Cloud (Google managed).